**Leaving token room for reasoning and reply**

A token limit sized only for the expected length of an answer overlooks the tokens Claude uses to reason beforehand. In the Messages API, thinking and the answer draw on the same limit, and that limit is the `max_tokens` parameter. This Python SDK request to Claude Opus 5.6 sets it with both in mind:

```python
import anthropic

client = anthropic.Anthropic()

response = client.messages.create(
    model="claude-opus-5-6",
    max_tokens=16000,
    thinking={"type": "adaptive"},
    messages=[{"role": "user", "content": "What is 25% off $120?"}],
)
```